**Q: I've run WooCommerce stores for years and have already moved to Checkout Blocks. I assume the WooCommerce Sales & CRO - Automations.app plugin only troubleshoots classic checkout. Correct?**

No, that assumption is mistaken. According to its Claude marketplace listing, the WooCommerce Sales & CRO - Automations.app plugin handles shipping and payment troubleshooting for both Checkout Blocks and classic checkout, so a store on either one is within its stated scope. Troubleshooting is only part of what it includes. The plugin contains ten WordPress ecommerce skills, and between them they also cover conversion rate optimization (CRO), product variations, and coupon profitability.